**`timeout_error` versus `stop_reason: "server_timeout"`**

A Claude API request that outlasts the server's working time ends one of two ways. Normally the result is a `timeout_error`. With the beta `resumption` parameter enabled, the response carries `stop_reason: "server_timeout"`, unless no new output exists or a clean stop isn't possible. The working time is 60 minutes by default and can be lowered as far as 15, in whole minutes, through the beta `server_timeout_minutes` parameter, which acts as an imprecise upper bound. Clients that turn on `resumption` may match their own timeout to that number.